**Q: Which variables go in `.env` on an extra Docker Compose host for a Claude Enterprise MCP tunnel? Does it get a fresh tunnel ID?**

It keeps the same tunnel ID. Take all four values from the first host's `.env` file:

```bash
mkdir -p mcp-tunnel/config && cd mcp-tunnel
cat > .env <<'EOF'
TUNNEL_ID=tnl_01...
TUNNEL_DOMAIN=abc123.tunnel.anthropic.com
PROXY_IMAGE=us-docker.pkg.dev/anthropic-public-registry/images/tunnel-gateway@<gateway-digest>
TUNNEL_CLIENT_IMAGE=us-docker.pkg.dev/anthropic-public-registry/images/tunnel-client@<client-digest>
EOF
```

`PROXY_IMAGE` points to the `tunnel-gateway` image and `TUNNEL_CLIENT_IMAGE` to the `tunnel-client` image, each by digest.

Before running this, check whether the machine already runs a tunnel stack from a directory named `mcp-tunnel`. If it does, pick another install name and use it in place of `mcp-tunnel`. Reusing the name replaces that stack's containers and can overwrite its files.